Svetlana is writing tests for a tool that moves consultants into project access groups at her Claude Enterprise firm. Her current test treats every HTTP 400 as one identical failure, and she wants the tool to tell the cases apart.

The tool relies on Add RBAC Group Member, the Claude API endpoint at `POST /v1/organizations/rbac_groups/{rbac_group_id}/members` that adds a User to an RBAC Group. Two of its specific error codes come with HTTP status 400:

- `rbac_group_grants_owner_access`
- `rbac_group_owner_access_unconfirmed`

Since both share a status, the only way to distinguish them is to read `error.details.error_code` in the response body. Svetlana can write one test for each string, plus one more for the general HTTP errors that any method can return. The endpoint works for Claude Enterprise organizations only.